`user_consent_revoked` and its counterpart `user_consent_recorded` make up the consent activities of the Compliance API Activity Feed, which is served at `GET /v1/compliance/activities`. The feed returns an entry of either type on one condition: it must have an `organization_id`, the field that identifies the organization where an activity occurred. The recording date plays no part in this rule, so an old consent entry and a recent one are both withheld when they have no organization.